After deleting the Secrets of a departing Helm install of a Claude Enterprise MCP tunnel, you may discover that a setup Job which failed is still in the namespace, or that its pods are. One command clears the Job together with its objects across five resource types, picking them out by the name `mcp-tunnel-setup`:

```bash
kubectl delete job,sa,role,rolebinding,netpol -n mcp-tunnel \
  --field-selector metadata.name=mcp-tunnel-setup
```